**I keep seeing IDs that start with `fdrl_` in our Claude organization. What are those objects for?**

Those are federation rules, part of Workload Identity Federation (WIF). Each one links two other resources: an issuer (`fdis_...`), which is a registered OIDC identity provider, and a service account (`svac_...`), the non-human identity that a federated token acts as.

Three fields carry the logic:

- `issuer_id` names the provider whose JWTs the rule considers.
- `match` lists the conditions a JWT has to satisfy, such as a `subject_prefix` or specific `claims`.
- `target` names the service account.

When a JWT from that issuer meets the `match` conditions, it can mint a token that acts as the target service account.